With a deadline close, the developer of a university's grant-writing assistant looks for setup steps to skip. He thinks he might attach the school's own encryption key now as a trial and detach it if anything breaks. The assistant runs on Claude Platform on AWS.

In the setup of Enterprise Frontier Safeguards (EFS, in beta), the customer-managed key is the one optional step, so it is the only thing he can leave out. It can't be tried and then removed, because attaching a customer-managed key is permanent. Two further effects come with it. It can permanently turn on Access Transparency, which records Anthropic personnel access to the data that Access Transparency covers. It also turns off some features, so he should review what changes with a key and confirm that the assistant can do without those features before attaching one.